**Worked example: one student's AI collaboration policy**

Claude Academy's AI Fluency for Students course encourages each learner to write a personal AI collaboration policy, on the view that a personal commitment to responsible AI use helps a person navigate ethical complexities. The example below follows an imagined history student, Dana. Her answers are her own choices and are not rules set by the course.

Dana begins with the values-and-boundaries prompts from the Foundation Building exercise in Lesson 5.

- *Core values around learning, integrity and achievement:* she wants her grades to reflect what she understands.
- *Red lines (situations where she absolutely will not use AI):* writing the argument of a graded essay.
- *Where AI support feels appropriate and beneficial:* quizzing herself before exams.
- *How she wants others to perceive her AI use:* as open and careful.
- *The professional she wants to become:* a researcher who reads sources closely.

She then sorts these notes into the four parts that the course suggests for a policy.

| Policy part | Dana's entry |
|---|---|
| When to engage with AI, and when not to | Yes for revision, no for essay arguments |
| How to use AI for learning | Ask for practice questions and answer them unaided |
| Transparency commitments | Tell instructors what role AI played |
| Strategies for keeping skills sharp | Summarize each reading herself first |

Because the course treats continuous reflection as crucial for growth and for staying aligned with one's values, Dana adds its three questions at the bottom: "Is this helping me grow?", "Am I developing needed skills?" and "Am I being honest about AI's role?"